Marcus, an IT director at a manufacturer, warned his data team to ration their Claude use, fearing that their big projects would drain some shared pot and lock out the sales staff. He also went looking for a balance to top up and found none.

His company is on a sales-assisted Claude Enterprise plan, which has no credit balance to run down. Each person's usage is metered and added to one monthly invoice, which shows the organization's usage for that billing period. The data team's heavy work therefore doesn't block the sales staff; it only makes the bill larger. If Marcus's real concern is cost, the tool is a spend limit, a configured maximum on spending. An organization that wants a ceiling sets spend limits in Organization settings > Usage, and usage does not continue past a limit once it is reached.